**Glossary: terms for a Claude agent that thinks while it uses tools**

These entries describe the Claude API with `claude-opus-5-6`, adaptive thinking and the Python SDK.

**Thinking block.** A content block of type `"thinking"` that holds Claude's reasoning. When a response has one, it comes first. `claude-opus-5-6` can leave it out when the next step is obvious.

**`display: "summarized"`.** A setting inside the `thinking` parameter, written `thinking={"type": "adaptive", "display": "summarized"}`. With it, thinking blocks contain printable text.

**Tool-call response.** A response in which Claude has chosen to call a tool. The `tool_use` block closes the response, and no final answer is included.

**Note before a call.** A short remark such as "I'll start with the product record." It shows up as a text block, or as thinking when the note is a progress update.

**Assistant turn.** The whole sequence of requests in one tool loop. Anthropic's inventory agent needs three requests to answer one stock question, and together they count as one turn.

**Interleaved thinking.** Claude thinking again after each tool result inside that turn.

**Block dispatch.** The pattern for printing a mixed response: walk through `response.content` and branch on `block.type`.

```python
for block in response.content:
    match block.type:
        case "thinking" if block.thinking:
            print(f"[thinking] {block.thinking}")
        case "tool_use":
            print(f"[tool_use] {block.input['id']}")
        case "text":
            print(f"[text] {block.text}")
```

The guard `if block.thinking` skips thinking blocks that have no text. A tool call's arguments are in `block.input` (here an `id` for a `get_record` tool), and ordinary prose is in `block.text`.